**I registered my cluster as an issuer. How do I say "this Kubernetes service account maps to that Anthropic service account"?**

That mapping is a federation rule in Claude API Workload Identity Federation. Its `match` block checks the service account's `sub` claim and the audience you set on the projected token, and its `target` names the Anthropic service account:

```json
{
  "name": "onprem-inference",
  "issuer_id": "fdis_...",
  "match": {
    "subject_prefix": "system:serviceaccount:inference:inference-worker",
    "audience": "https://api.anthropic.com"
  },
  "target": {
    "type": "service_account",
    "service_account_id": "svac_..."
  },
  "workspace_id": "wrkspc_...",
  "oauth_scope": "workspace:developer",
  "token_lifetime_seconds": 3600
}
```

This rule covers the Kubernetes service account `inference-worker` in the `inference` namespace. Keep `subject_prefix` as specific as the workload allows, and give the rule's `fdrl_...` ID to the pod as `ANTHROPIC_FEDERATION_RULE_ID`.